**Getting one cited brief on a big question**

Some questions are large enough to justify many searches and a wait of minutes. For these, Claude can carry out the searching and hand back a single brief that cites what it found. Because of the time involved, smaller questions are not the intended use. The option is called Research, it appears in the + menu of Claude, and using it requires a paid plan.